**I was under the impression that each organization in Claude for Government has to have its own billing account. Is that right? And could one organization draw on two?**

Neither is the case. A billing account in Claude for Government is where the agency's credits and seats live, and every organization is linked to exactly one, so a single organization can't be linked to two. The reverse is flexible: several organizations can share the same billing account, or each organization can have its own. Separate billing accounts are the choice when one group's usage must never draw down another group's balance. Anthropic sets up the billing accounts with your agency.